Devon kept a spreadsheet of test results for his CSV analysis Agent Skill and marked every row green when the skill fired. A teammate noticed that one green row was a request to convert JSON to YAML, where the skill should have stayed out.

Each trigger eval query for an Agent Skill carries a `should_trigger` label, and passing depends on matching it:

```json
[
  { "query": "whats the quickest way to convert this json file to yaml", "should_trigger": false }
]
```

A query passes in two cases only: `should_trigger` is `true` and the skill was invoked, or `should_trigger` is `false` and the skill was not invoked. Devon's JSON-to-YAML row is therefore a failure, since the skill was invoked on a query labeled `false`. He rescored the sheet by comparing each outcome against its label.